**Claude Platform on AWS: what do I reference in an IAM policy to deny a workspace?**

Name the workspace's Amazon Resource Name (ARN). Identity and access management (IAM) policies that name that ARN grant or deny access to the workspace, and each request states which workspace it targets in the `anthropic-workspace-id` header:

```
anthropic-workspace-id: wrkspc_01JwQvzr7rXLA5AGx3HKfFUJ
```

Don't assume the deny follows a person into the Claude Console. A Console session covers the entire organization rather than one workspace, and some Console pages bypass IAM checks. Treat Console access as a separate question when you decide who should get it.